Grid workspaces that aren't set up are absent from the Claude Tag API's workspace list. An organization that connected a Slack Enterprise Grid therefore can't treat the result of List Slack Workspaces as a complete roster of its Grid. The place to check for the missing workspaces is claude.ai. The Claude Tag API is in beta, and access to it is limited to Claude Enterprise organizations.